**Q: I'm new to this. Am I right that with the Yardi Matrix plugin for Claude I'd basically ask questions about properties and get answers back?**

That matches how the plugin is described. According to its listing in the Claude marketplace, Yardi Matrix lets you "ask straightforward questions about properties, markets and portfolios" and get the answers you need from Yardi Matrix. So the questions can be about individual properties, a market or a whole portfolio.

The listing gives examples of what those questions can cover: finding properties by location, owner or risk profile, pulling rent trends and occupancy metrics, and benchmarking a portfolio against its markets.